**Code Review for Claude Code: default scope**

Code Review for Claude Code focuses on correctness by default, which means bugs that would break production. Formatting preferences and missing test coverage fall outside that default when it reviews a GitHub pull request. A team can expand what it checks by adding guidance files to the repository. The feature is available on Team and Enterprise plans, but not for organizations with zero data retention enabled.